# Launch checklist for a spend dashboard built on the Usage and Cost Analytics API

Run through these items before a dashboard service starts polling the Usage and Cost Analytics API in production.

**Beta headers are present.** The API is in beta, so each request must include `anthropic-beta: analytics-usage-cost-2026-08-24` along with an `anthropic-version` header. Code that goes through the SDK or the `ant` CLI gets both for free. Any path that makes direct HTTP calls needs them added.

**The credential matches the deployment.** A Claude Console organization sends a Console Admin API key or another Admin API credential, for example an access token scoped `org:admin`. On Claude Platform on AWS and on Claude Models on Google Cloud (Anthropic managed), requests use that platform's credentials instead, so confirm which case applies before wiring up secrets.

**An Admin API key belongs to this service alone.** Create a dedicated key for the collector instead of reusing one from another system.

**The key is stored and rotated properly.** It lives in a secrets manager and is replaced regularly. With a Console Admin API key, choosing an expiration at creation time enforces that rotation.

**A keyless option has been considered.** Console organizations can set up a Workload Identity Federation rule with the `org:admin` scope. The service then receives short-lived tokens, and no long-lived key exists that could leak.

**The service names itself.** Integrations should send a User-Agent header so that Anthropic can better understand usage patterns. The format looks like this, with your own app name, version and URL:

```text
User-Agent: YourApp/1.0.0 (https://yourapp.com)
```